**I assumed the leftover `files-api-2025-04-14` header in our code was harmless dead weight now. Does leaving it in change anything?**

Yes, it changes what comes back. `files-api-2025-04-14` is the older beta header for the Claude Files API, and it affects `expires_at`, the field that reports when a stored file expires. Requests that send the header get `expires_at` back only when the file has an expiry set.

With the current approach, `client.files` in the `anthropic` Python SDK (0.124.0 or later) with no beta header, a file that has no expiry reports `expires_at` as `None`. The Files API is out of beta, so the header is no longer needed. Remove it, call `client.files` directly, and treat `None` as meaning that the file has no expiry.